A chief operating officer is tired of meetings where finance, engineering and leadership argue about cloud spending without shared facts. Before looking at a new tool, she wants to know what each group would get out of it.

Anthropic's case study of Pelanor, whose FinOps (cloud cost management) platform uses Claude, answers group by group. Through conversations with Claude on the platform, finance teams can attribute costs to specific business outcomes. Engineers see the real cost impact of their code. Executives make informed decisions about infrastructure investments. The case study frames this as a shift from static dashboards to intelligent analysis. It rests on Pelanor's mapping of infrastructure costs to applications, features, teams and individual users. Pelanor selected Claude 3 Opus first and later adopted releases including Claude 4 Opus.